**Fetched keys versus pasted keys**

Whenever a self-hosted Claude Managed Agents deployment has a new key set, an administrator who pasted the keys into the authorization server must swap in the entire new set immediately, and do the same in any registered client. A server that fetches the keys instead holds them no longer than 5 minutes. These are the keys that verify workload authorization grants. The operator provides them, together with the deployment's issuer URL, as the key set at the deployment's `jwks_uri`.